**I maintain an open-source project in a public GitHub repo. Only maintainers can push, so the Claude Security GitHub Actions job should be fine for us, shouldn't it?**

Trusted pushers settle one risk, but a public repository has another. The Claude Security plugin's GitHub Actions job produces a review on the pull request, a job summary, and a report artifact. In a public repository, any of those three can disclose a live vulnerability.

To keep findings private, run the plugin's scan in your Claude Code session instead. A session scan can cover the whole repository or only a set of changes, such as a pull request's diff. Also note that by default the job fails for pull requests that come from forks.